**Page size when reading a telemetry destination's workspaces**

Twenty entries per page is the default size when the Claude API lists the workspaces on a telemetry destination's workspace list. A caller can shrink the page to a single entry or enlarge it to as many as 1,000. The control for this is the optional `limit` query parameter on `GET /v1/organizations/telemetry_destinations/{destination_id}/workspaces`, the beta List Telemetry Destination Workspaces endpoint.